A Claude Platform user profile links to one Anthropic organization only. When an end customer opens an enrollment link for a profile that's already linked elsewhere, the Verification Portal says **This partner profile is already linked to a different organization** and doesn't link it. An admin or owner of the currently linked organization can unlink it under **Linked accounts** in the portal. You then create a new enrollment link and send it to the end customer.